At a family-owned bike shop, the owner's niece gets useful results from AI, the two mechanics have never tried it, and the owner pastes in questions and hopes for the best. The owner, Priya, would like everyone to learn the same practical way of working with these tools.

"AI Fluency for small businesses" on Claude Academy fits this need because it is meant for both small business owners and their staff. Its purpose is to build practical skills for collaborating with AI, and it teaches them through the 4D Framework, whose four parts are Delegation, Description, Discernment, and Diligence. Priya can find the resource under "Start here" in the Claude Academy collection "Claude for small business" and ask her niece and the mechanics to go through it as well, so that the whole shop learns from one framework.